**Intake letter to the owner of an MCP server we want our agents to call**

Thank you for offering your wiki's MCP server to our agents. We run Claude Managed Agents self-hosted and plan to reach you with workload authorization grants, a beta feature. Here is what you will see from us and what we need back.

*What arrives at your side.* Our server signs a grant, which is a JSON Web Token (JWT) with a short lifetime, and exchanges it at the authorization server that protects your MCP server. The grant names one of our agents. It does not name a person.

*Please confirm these points about your endpoint.*

1. It speaks the streamable HTTP transport.
2. Its URL starts with `https`, has no query, and contains no `%` character.
3. The authorization server in front of it fits the requirements for grants, or is the open-source server Keycloak with the extra setup done.

*Please act on these two items.* First, you and the authorization server's owner each configure your server to accept workload authorization grants. Second, each of you tells us whether any port that grants need also hosts a service that trusts requests from our network. We will not allow your hosts until both of you confirm that none does. If either of you cannot confirm it, the standard setup does not cover our case, so we will stop and consult the documentation in our release's archive for other ways to protect that service.

*Why we ask who operates the server.* Your MCP server can use each token that it receives or hand it onward, and a token written into a tool result joins our session history. We therefore list only servers whose operator we trust. For your own planning, note that anyone on our side who can start or message an agent's sessions uses that agent's access.